# Questions from a team ending its Claude Models on Google Cloud (Anthropic managed) subscription

These answers are for teams that use Enterprise Frontier Safeguards (EFS, in beta) with customer-owned storage, which keeps a workspace's Sealed Safety Data in a bucket in the team's own Google Cloud account.

**If we cancel the subscription, does the bucket detach by itself?**
No. On Claude Models on Google Cloud (Anthropic managed), canceling leaves each workspace on its bucket, and so does deleting the project. Finish leaving the bucket first.

**What does leaving involve?**
There are three stages, and running them out of order can lose data. Move every workspace off the bucket. Check that new objects have stopped arriving. Finally, stop pipelines from applying the Terraform setup file, wait for your Anthropic account team to confirm that Anthropic has stopped using the bucket, and remove Anthropic's grants and nothing else.

**Where in the Claude Console do we move a workspace?**
First respond to its open Safety Cases and wait until they close. Then use its **Data retention** page at https://platform.claude.com/data-controls/retention. The choices are the **Anthropic managed** card, the **Legacy ZDR** (Zero Data Retention) card if it's listed, or a different bucket under **Sealed Safety Data storage**. Speak to your account team before picking a different bucket. Look at **Safety Case and Transcript storage** as well, change it if it still names the old bucket, and save.

**Can a workspace that went to Legacy ZDR come back?**
On this platform, the route back to EFS after **Legacy ZDR** is a new workspace, created on the **Enterprise Frontier Safeguards** card.